You never have to take a proof from Anthropic's Access Transparency transparency log (beta) on trust. Hashes returned by the `/inclusion` or `/consistency` endpoint get verified against a signed checkpoint, the statement that commits to the log's history. You can also skip those convenience endpoints and compute every proof from Merkle hash tiles. The log's tiles, entry bundles and checkpoints all use one open wire format, followed exactly: C2SP tlog-tiles.